**Intruder on a shared cluster: how many MCP tunnels do I respond for?**

*We think someone got into a Kubernetes cluster. It hosts installs for three Claude Enterprise MCP tunnels, but only one looks odd. Can I handle just that one?*

No. When you suspect an intruder in a cluster or host that runs the tunnel stack, carry out the compromise response for each tunnel that has an install there. In your case, that means all three tunnels, whether or not they look unusual.

The response shuts a tunnel down and replaces it, so plan for the Owner's archive step and the engineer's log saving and shutdown for every affected tunnel. The same rule holds for a single host running Docker Compose installs.